`DocumentBlockParam` is the content block that places an uploaded PDF in a Messages API request in the Anthropic C# SDK. Its `Source` is a `FileDocumentSource` whose `FileID` is `meta.ID`, where `meta` is the `FileMetadata` returned by `client.Files.Upload` (SDK 12.41.0 or later, no beta header). The block sits beside a `TextBlockParam` in the `List<ContentBlockParam>` given to a `UserMessageParam`.

```csharp
var message = await client.Messages.Create(new MessageCreateParams
{
    Model = "claude-opus-5-6",
    MaxTokens = 1024,
    Messages =
    [
        new UserMessageParam
        {
            Content = new List<ContentBlockParam>
            {
                new DocumentBlockParam { Source = new FileDocumentSource { FileID = meta.ID } },
                new TextBlockParam { Text = "Summarize this document." },
            },
        },
    ],
});
```